**Q: We use customer-managed encryption keys. I finished Set up for Claude Science in Claude, but members still can't bring over their desktop app projects. What did I miss?**

**Set up** leaves one setting untouched for organizations like yours. When an organization has customer-managed encryption keys (CMEK), HIPAA or FERPA compliance enabled, or zero data retention for Claude Code, **Set up** doesn't turn on **Allow members to add previous Claude Science app work**. An admin has to turn it on by hand in **Organization settings > Claude Science**.

A similar rule covers organizations whose data and compliance configuration isn't supported yet: if the setting is available to them, it stays off until an admin turns it on. Organizations with HIPAA compliance enabled should also note that members can't add work after March 31, 2027.